The Vaadin MCP server is a hosted server that comes with Vaadin Skills, a Claude marketplace plugin for Vaadin 25 development with Java/Flow. It is reached at mcp.vaadin.com. The server has two stated uses: it provides current Vaadin documentation, and it supports looking up Vaadin APIs. It is included alongside the plugin's skills.